**Is a user's voice used to train Anthropic's models?**

A Claude for Work user who speaks prompts into a Claude mobile app may ask whether their voice becomes training material. It does not: Anthropic keeps the voice out of the training of its models. The commitment is stated for commercial products, a group that includes Claude for Work and the Anthropic API, and the feature it covers is dictation, which lets a user speak a prompt to Claude.